A maintainer creating a new breakout for the Claude Agent SDK workshop (the anthropics/agent-sdk-workshop repo, built on the Python SDK) does not begin from an empty folder. Breakouts are the sessions where attendees compose agents from ready-made tool and sub-agent libraries, and all of them share one shape: `config.py`, `run.py`, `README.md` and `data/`. The work starts by duplicating an existing template directory into `02-breakouts/your-name/`, with the chosen name in place of `your-name`. The directory to duplicate is `extend/_template/`.